**I've wired up plenty of REST integrations and prefer reading raw payloads to reading framework code. Where can I inspect what a Claude tool call actually sends and receives?**

Look at Anthropic's example "Reading the requests of a Messages API tool loop," one of the thinking examples for Claude Platform. It takes a single tool call and follows the two requests and responses behind it, field by field.

The scope is narrow: one tool call, with two requests going to the Messages API and a response for each. Since the walkthrough goes through the individual fields, you can keep it open beside your own captured traffic and compare the two as you read.